# FAQ: Sharing Claude Artifacts on Free, Pro, Max and Ultra

**Can I share a link on the Free plan?**
Yes, for docs, slides and sheets, once your account is at least 30 days old. Link sharing is also offered on Pro, Max, Ultra, Team and Enterprise.

**What are the steps?**
Open the artifact and click "Share." Open the menu that shows who can open it, choose who else can, then copy the link and send it.

**What does that menu offer?**
It reads "Only you" until the artifact is shared. The choices are "Only people invited" and "Anyone with the link," which on Free apply to docs, slides and sheets.

**How do I give access to particular people?**
On Pro, Max and Ultra, invite them by email, a feature that's in beta.

**Can I share with a whole organization or a group?**
Sharing with everyone or with specific people in an organization is a Team and Enterprise option, where the "Share" menu lets you add colleagues and set each one's access level. Groups require Enterprise.

**Why can't I change sharing on my phone?**
Claude for iOS and Claude for Android don't support changing sharing settings. Claude on the web and Claude Desktop do.

**Why does my artifact show "Publish" and not "Share"?**
It's a legacy artifact, made in a chat. Those display "Publish" or "Share & copy link." Live artifacts, meaning Cowork artifacts made before August 19, 2026, are another special case with sharing rules of their own.